**Handling a Claude Managed Agents tool call that has no handler**

A Claude Managed Agents session at `requires_action` stays idle until the application answers, so a custom-tool call that the application cannot service still needs a reply. The Claude Cookbook's Python fraud-review example for MongoDB Atlas looks up the tool's name in its `handlers` dict, after first routing `escalate` calls to the human reviewer. When the lookup finds nothing, the loop still sends a result for that event ID: a dict with an `error` key whose value is `unknown tool` followed by the tool's name.

```python
if handlers.get(call.name) is None:
    send(event_id, {"error": f"unknown tool {call.name}"})
```